`iat` is one of two claims that Anthropic's Workload Identity Federation requires on a JWT-SVID (a SPIFFE workload's signed token) beyond what the JWT-SVID spec mandates, and SPIRE sets it automatically. The other, `iss`, comes from SPIRE Server's `jwt_issuer` setting, shown here in an excerpt of `server.conf`:

```text
server {
    trust_domain         = "prod.example.com"
    jwt_issuer           = "https://oidc-discovery.prod.example.com"
    # ...
}
```

With this configuration, issued tokens carry `https://oidc-discovery.prod.example.com` as `iss`.